# Decision guide: keep or revert after a hill-climb round

When a Claude-powered app is tuned by eval hill-climbing (`/claude-api hillclimb`), the eval cases are divided in two. The train split holds the cases an analyzer subagent reads to propose changes. The test split supplies the number that counts in the end: its delta against the starting point. After each round, compare both scores and act on the pattern.

| What happened | Reading | Action |
|---|---|---|
| Train rose, test did not | The change overfit to the cases the analyzer read | Revert, and try a different angle next round |
| Train regressed as well | The round made things worse | Revert before the next round; stack nothing on it |
| Train fell, test rose | Noise, at low rep counts | Keep only if a second run shows the same pattern |
| Rounds tie | The scores do not separate them | Prefer the later round |

Reps are repeated runs of the eval cases. With few of them, a mismatched result like the third row earns a rerun before it earns a place in the codebase.

One pattern shows only across several rounds. The point estimates creep upward, yet the intervals around them keep overlapping, so nothing has moved outside noise. That is likely a plateau, however encouraging the trend line looks. Before another content round, meaning another edit to the artifact being tuned, sort the remaining train failures by root cause. Buckets include a true gap in the artifact, disagreement with the grader, and harness or infrastructure trouble. Late in a climb, more of the failures come from causes that content edits cannot move.